**A prompt that doesn't grow has nothing to cache**

Where tool results land decided whether caching was used in a November 2026 Claude Cookbook demo that paged through insurance payouts. When pages flowed to a script in a code execution container (programmatic tool calling), the prompt did not grow, so those Claude API requests asked for no caching. When the model called the tool directly and each page joined the conversation, every request carried the prompt caching parameter `cache_control`. The Python `extra` dict below is unpacked into each request.

```python
extra = {"cache_control": {"type": "ephemeral"}}  # direct calls
extra = {}                                        # calls from a script
```